**Where to go when a Claude API project needs a key**

A developer whose organization is building with the Claude API will at some point ask where the API key comes from. The answer depends on the organization having an account with Anthropic's Console, and on the understanding that the Commercial Terms of Service govern access to the API. With that account in place, the developer's destination for generating a key is the Claude Console.